A question asking how it went can appear after a person speaks a prompt in the Claude app for iOS or Android. Anthropic may ask this once someone has used dictation, the speech-to-text way of entering prompts, in certain languages. The question is tied to some of the supported languages and may not come up at all.